**My Claude app passes results along to an outside service. Does Anthropic's zero retention follow the data there?**

Coverage stops at the outside service. Legacy zero data retention (Legacy ZDR) on the Claude API is Anthropic's commitment not to store prompts or responses at rest after the API response is returned, except where needed to comply with law or combat misuse. Data processed by third-party websites, tools, or other integrations is not covered. Some of those services may have similar offerings of their own, so review the data handling practices of each one separately.

Two further exclusions apply even with no third party involved: flagged content and legal holds both fall outside Legacy ZDR coverage.